**Q: Before I pull the standard Claude Desktop package to install the same-version offline one, how can I tell whether user conversations live somewhere Windows might wipe?**

Inspect each Windows device before removing its package. From the system account or an elevated session, look in every user's profile, including those of users who aren't signed in, for these folders:

```
C:\Users\<user>\AppData\Local\Packages\Claude_pzs8sxrjxfjjc\LocalCache\Local\Claude-3p
C:\Users\<user>\AppData\Local\Packages\Claude_pzs8sxrjxfjjc\LocalCache\Roaming\Claude-3p
```

One match for one user is enough to stop. Leave the package installed and contact your Anthropic representative. The `Claude_pzs8sxrjxfjjc` folder can hold conversations and settings of Claude Desktop on third-party (3P), and Windows can delete that folder once the standard package is removed and the offline one isn't yet provisioned.